`ToolAnnotations` in the Model Context Protocol (MCP) specification, version 2026-07-28, defines a default for each of its four boolean hints, which describe a tool to clients. `readOnlyHint` and `idempotentHint` default to `false`, while `destructiveHint` and `openWorldHint` default to `true`. A tool that omits them is described as possibly modifying its environment, possibly destructive, not idempotent and open-world. Written out, the defaults are as follows, and they remain unguaranteed hints.

```json
"annotations": {
  "readOnlyHint": false,
  "destructiveHint": true,
  "idempotentHint": false,
  "openWorldHint": true
}
```